**What a Claude Tag record shows about a saved setting**

Suppose a channel manager in Claude Tag saves a new default model, repository, or set of channel instructions on a Slack channel's Configure page. An admin can later see which field was changed, but not the value that was entered. Changes to a manager role's reach are traceable as well: each time a channel joins or leaves a channel manager role, the role is noted with its channel count before and after. Both kinds of record sit in the organization's audit log, available through the Compliance API.